# Reference card: Claude Opus 5.6 request fields and their SDK spellings

A codebase with services in several languages needs more than one search string when it moves to Claude Opus 5.6 (`claude-opus-5-6`). Three Messages API fields with model-specific rules are spelled differently across Anthropic's SDKs.

**`thinking`** (`Thinking` in C# and Go)
- Valid options: leave the field out, or set its type to `"adaptive"`.
- Both options give adaptive thinking, which Claude Opus 5.6 always runs.
- Other settings can return a 400 error.

**`tool_choice`** (`toolChoice` in Java and PHP, `ToolChoice` in C# and Go)
- Valid types: `auto`, which is the default, and `none`.
- Other types can return a 400 error.
- Claude Opus 5.6 can't be forced to call a tool. Request the call in the prompt.

**`fallbacks`**, beta (`Fallbacks` in C# and Go)
- The list may contain only permitted fallback models.
- Naming any other model can return a 400 error.

One likely search hit on `thinking` is code that switched it off to save tokens, such as this Python argument sent to `claude-opus-5`:

```python
thinking={"type": "disabled"},
```

On Claude Opus 5.6 the replacement is a lower effort level, where effort is the `output_config` setting for how much the model thinks. Remove the argument above, or change its type to `"adaptive"`. This version keeps the field:

```python
client.messages.create(
    model="claude-opus-5-6",
    max_tokens=16000,
    thinking={"type": "adaptive"},
    output_config={"effort": "low"},
    messages=[{"role": "user", "content": "..."}],
)
```